A sales rep at a software company has a promising contact and ten minutes before her next call. She wants a personal note written from what this person has actually been doing, and she may want it sent afterward.

The compose-outreach skill covers both parts. It belongs to the partner-built Common Room plugin in Anthropic's knowledge-work-plugins GitHub repository, and the plugin connects Claude to Common Room's MCP server. The skill generates personalized outreach messages from Common Room signals, and it enrolls the contact in a sequence when the seller wants to send.

She starts it with an ordinary request. Its triggers include "draft outreach to [person]", "write an email to [name]", "compose a message for [contact]", "enroll [person] in [sequence]", "send this" and "add them to a sequence", along with any other outreach drafting request.